Your own login page becomes the app's OAuth server, as RFC 8252 describes, when an app waiting on Sign in with Claude (beta) opens it. The app sends its own `state` and code challenge. The page passes back only a single-use code, and only by redirecting to a registered URI that the app receives on the device. Match that URI exactly, except for a local URI's port. If an HTTPS URI opens in a browser, its server discards the code and redirects to an error page. The app checks `state` and redeems the code with its verifier.